**My Claude Desktop preview server won't start because the port is taken, and my npm script has the port written into it. Surely `"autoPort": true` fixes that?**

Only if the script reads the `PORT` environment variable. Otherwise, setting `"autoPort": true` in `.claude/launch.json` won't help.

You've hit the case where the Code tab leaves a server stopped: the preferred port is in use, `autoPort` is unset, an `npm`, `yarn`, `pnpm`, or `bun` script starts the server, the script hardcodes the port (or Claude can't inspect it), and `runtimeArgs` doesn't pass the port. Any of three fixes applies:

- Free the port that is in use.
- Take the hardcoded value out of the script.
- Change the entry's `port` so that it matches the script.